# How to prototype a recipe card feature in the Simulator

The goal is a typed `Recipe` value from Claude, first from a text prompt and later from a photo of a dish. The steps use Swift, Xcode 27 (beta) and Claude for Foundation Models, which is in beta and exposes Claude through Apple's Foundation Models framework.

**Step 1: authenticate for development.** App Attest doesn't work in the Simulator, so pass a Developer API key scoped to one workspace:

```swift
let model = ClaudeLanguageModel(name: .sonnet5, auth: .apiKey("YOUR_API_KEY"))
```

This line must not ship. Anyone can pull the key out of a released app and run requests at your expense, so move to App Attest or a proxy before release.

**Step 2: describe the result.** `@Generable` marks a type the model can produce, and `@Guide(description:)` explains each field.

```swift
@Generable
struct Recipe {
  @Guide(description: "Name of the dish") var title: String
  @Guide(description: "Number of servings") var servings: Int
}
```

**Step 3: request it.** On a `LanguageModelSession` created with `model`, name the type in `generating:`. Claude's structured outputs return a value of that type.

```swift
let response = try await session.respond(to: "Suggest a lentil soup.", generating: Recipe.self)
print(response.content.title)
```

**Step 4: check capabilities before swapping models.** All compiled-in `ClaudeModel` constants, `.sonnet5` among them, include structured output. With a model that lacks it, expect `LanguageModelError.unsupportedGenerationGuide` rather than a quiet fallback.

**Step 5: add the photo.** Image input is a capability too: models that have it declare the framework's vision capability. Send the picture through the framework's standard session API. Conversion to the Claude API's image format is the package's job.